Moody's Credit MCP, as listed on the Claude marketplace, includes eight categories of data:

- Global entity firmographics and identifiers
- Entity hierarchies and ownership structures
- Detailed global entity financials
- Moody's Ratings credit ratings and research
- Expected default frequency
- Economic data and research
- News and media
- Annual reports

The first three items describe entities themselves, while the rest cover ratings, default measures, economics, news and company reporting.